**Decision guide: which Claude Compliance API activity type answers the question?**

The activity feed of the Claude Compliance API, `GET /v1/compliance/activities`, accepts an `activity_types[]` filter, which cannot be combined with `exclude_activity_types[]`. Start from the question and pick the type.

**Did a resource attached to an agent session change?** Filter on `platform_agent_session_resource_updated`. The record names the updated item in `resource_id` ("resource_01HX...") and its owning session in `session_id` ("session_01HX...").

**Was a thread archived inside an agent session?** Choose `platform_agent_session_thread_archived`. Here `thread_id` ("thread_01HX...") identifies the archived thread, and `session_id` identifies the session that contains it. Archiving a whole session is a separate type, `platform_agent_session_archived`.

**Did a mobile device try to obtain Anthropic API credentials?** Use `platform_app_attest_authentication`, written when an attested device attempts to trade an Apple App Attest assertion for credentials. An optional `request_id` gives the Anthropic API request identifier for correlation.

**Was that attempt granted?** Stay with the same type and read its optional `status` object. The `outcome` string distinguishes a successful token exchange from a denied one, and an exchange that did not succeed can come with a short code in `reason`.

**Did the organization's API billing move to prepaid, and from what?** Select `platform_billing_upgraded_to_prepaid`. The earlier billing type, "api_evaluation" for instance, appears in `previous_billing_type`.

**Was a workspace's clearance grant request removed?** Look for `platform_clearance_workspace_grant_request_cleared`. A request that was created or updated is reported under `platform_clearance_workspace_grant_request_set` instead.